**Renewal as the way to add a hostname on an MCP tunnel**

The renewal procedure for your own server certificate on a Claude Enterprise MCP tunnel serves two purposes. One is replacing the certificate ahead of its expiry date, and the other is adding a hostname to it. The steps are identical in both cases: issue a new `tls.crt` and `tls.key`, check them, write them to each install and confirm the reload. The proxy loads the new certificate without being restarted.